**The data warehouse connection in Claude Tag**

A data warehouse connection in Claude Tag links a Slack channel to a warehouse such as BigQuery or Snowflake. For marketing teams, its job is to run the queries behind a campaign metrics digest, a recurring post that Claude makes in the channel with numbers like signups by campaign and week-over-week change. The digest needs this connection in order to run its queries, so confirm that the channel has it before scheduling the report. An admin can add the connection where it is missing.